**`updateQueueInterrupts`, `assignQueueMenuBasedInterrupt` and `deleteQueueInterruptMenu`**

These Zoom Contact Center API operations handle a queue's interrupts across two paths. `updateQueueInterrupts` updates the queue's interrupt settings at the `interrupt` path. At the separate `interrupt_menu` path, `assignQueueMenuBasedInterrupt` assigns a menu-based interrupt and `deleteQueueInterruptMenu` deletes the queue's interrupt menu configuration.

```
PATCH  /contact_center/queues/{queueId}/interrupt       updateQueueInterrupts
POST   /contact_center/queues/{queueId}/interrupt_menu  assignQueueMenuBasedInterrupt
DELETE /contact_center/queues/{queueId}/interrupt_menu  deleteQueueInterruptMenu
```